The per-person block is the basic unit of the run sheet, the pre-approval payroll summary defined by the payroll-prep skill in Anthropic's Small Business plugin. Each person gets one block, with lines for regular hours, overtime and PTO (paid time off), followed by gross pay. Any flag, meaning a note about a problem such as a clock-in with no clock-out, sits inside the block of the person it concerns. The skill does not gather flags in a separate section at the bottom, because that is where they get skipped.